To try her login-protected calculator server, Hana has been copying tokens by hand between a browser and a script. She wants one command that signs in and runs a tool.

The MCP Inspector does this for an OAuth-protected MCP server over HTTP. It needs Node.js 22.23.4+, 24.22.1+, or 26.12.1+. This command runs the full login flow and calls the `add` tool:

```bash
npx @modelcontextprotocol/inspector --cli http://localhost:3000/mcp --transport http \
  --protocol-era modern \
  --client-metadata-url https://app.example.com/oauth/client-metadata.json \
  --method tools/call --tool-name add --tool-arg a=2 b=3
```

The flag `--protocol-era modern` makes the Inspector use the 2026-07-28 protocol. The value of `--client-metadata-url` points to a client metadata document that Hana hosts herself. It has to list the Inspector's redirect URI in `redirect_uris`, and the authorization server must be able to fetch it.